"Init succeeds, join fails immediately" is the first entry in the Android Common Issues guide of the partner-built Zoom plugin for Claude. It describes a Zoom Meeting SDK app on Android where initialization completes but joining a meeting fails at once. The guide lists three checks. Verify that the signature is fresh and that the role is correct. Confirm that the meeting number and passcode are exact values. Finally, confirm that the auth path aligns with the join or start path, which means attendee versus host.